**We run Claude Sonnet 5.5 subagents. My teammate insists a frontier model as orchestrator will lift the results a lot. True?**

Anthropic's defect-search benchmark on Claude Managed Agents doesn't support that. With Claude Sonnet 5.5 subagents reading the parts, the choice of orchestrator (the delegating agent, run at `high` effort) barely moved the score:

| Orchestrator | Mean F1 | Cost per run |
| --- | --- | --- |
| Claude Opus 5.5 | 0.831 | $139 |
| Claude Fable 5.1 | 0.825 | $172 |
| Claude Fable 5.2 | 0.833 | $165 |

Fable 5.2 led Opus 5.5 by 0.2 points, with a 95% interval spanning zero, for 19% more money. All three pairings did beat Sonnet 5.5 working alone, which scored 0.760 for $103.